Ctrl+R, the key combination for matching text in Claude Code's prompt history, reached further after version 2.1.314 on October 30, 2026. It began matching text inside collapsed `[Pasted text]` pills, the collapsed labels that stand in for pasted content. An earlier prompt could therefore be found by words that appeared in its pasted part.